A freight company runs services in several languages, and all of them call Claude. One engineer wrote a Python function that logs each request and passes it onward, and now has to port it. His first question for each port is how to spell "pass it onward."

His function is Anthropic SDK middleware: code that receives the outgoing request and a next handler, which is either the next middleware or the step that sends the request with the HTTP client. The forwarding call differs by SDK:

| SDK | Forwarding call |
|---|---|
| Python | `call_next(request)` |
| TypeScript | `next(request)` |
| C# | `next(request, cancellationToken)` |
| Go | `next(req)` |
| Java | `nextClient.execute(request, requestOptions)` |
| PHP | `$next($request)` |
| Ruby | `call_next.call(request)` |
| Rust | `next.run(request)` |

C# and Java take a second argument, a cancellation token and request options respectively. In every language, the middleware returns that call's response or a replacement.